**Beginner question: people keep telling me to "use a skill" for Word documents and PDFs with Claude. Is that just a long prompt?**

It is more than prompt text. An Agent Skill is a package of task-specific instructions and files, and Claude loads it when it is relevant to the task at hand. Anthropic's pre-built skills include `docx` and `pdf`, which match your two formats, along with `pptx` for presentations and `xlsx` for spreadsheets.

On the Claude Messages API, you select skills in the `container` parameter and include the code execution tool, since skills run through code execution in that container. The Python arguments for Word documents look like this:

```python
container={"skills": [{"type": "anthropic", "skill_id": "docx", "version": "latest"}]},
tools=[{"type": "code_execution_20260521", "name": "code_execution"}],
```